**A backup script born of a wrong guess**

After every agent run, the developer of a recipe-scaling app has a script rush to save the conversation to disk, on the assumption that the platform forgets it once the job ends. The app uses Claude Managed Agents, which is in beta under the header `managed-agents-2026-04-01`.

The assumption is backwards. A Managed Agents session is a stateful resource, and its transcript persists until the developer deletes it. The script has no deadline to beat, and removing old transcripts is a step the developer takes deliberately.

This statefulness goes together with the feature's data retention status: Claude Managed Agents is not eligible for zero data retention (ZDR). A single exception exists, which is self-hosted Managed Agents under Legacy ZDR.